`GOPRIVATE`, written with `go env -w`, has to be set again in each session of a `limited` Claude Managed Agents (beta) environment. Its value can hold several hosts joined by commas. When `GONOSUMDB` is set as well, every `GOPRIVATE` host must also appear there. The two settings stop Go from verifying modules against `sum.golang.org`, so only trusted hosts belong in them.

```bash
go env -w GOPRIVATE=go.example.com,mods.example.com
go env -w GONOSUMDB=go.example.com,mods.example.com,cached.example.com
```